A developer building an agent that operates a computer needs to know which tool identifiers the chosen model accepts. On Claude Opus 4.8, computer use is available in two forms, one a toolset and one a tool version. The toolset is named `computer_toolset_20260801`, and the tool version is named `computer_20251124`. The capability works across image resolutions up to a maximum of 2576px / 3.75MP.